The gateway pods should be gone before a Helm release of a Claude Enterprise MCP tunnel install is removed. Set replicas to zero, wait for pod deletion, and chain the removal with `&&`, substituting your install name if it isn't `mcp-tunnel`:

```bash
kubectl -n mcp-tunnel scale deployment/mcp-tunnel --replicas=0
kubectl -n mcp-tunnel wait --for=delete pod --timeout=330s \
  -l app.kubernetes.io/instance=mcp-tunnel,app.kubernetes.io/component=gateway &&
  helm uninstall mcp-tunnel -n mcp-tunnel
```

Should the 330-second wait expire, look for a stuck pod with `kubectl -n mcp-tunnel get pods` before retrying. A successful wait lets `helm uninstall` proceed.